**I got a plain settings error from a setup call, not one of the `slack_channel_set_up_` codes. Bug in the Claude Tag API?**

Probably not. Check whether that Slack channel was already set up. In that case a setup request works like an update, and the errors you get back are an update's errors.

The outcome for your data differs too. A new channel whose setting is refused stays set up with nothing stored. A channel that was already set up keeps what it had stored after a refusal. The one exception is the reply mode exception, which applies after a `409`. If your code sends setup requests to both new and existing channels, handle both sets of errors. The Claude Tag API is a Claude Enterprise-only beta.